**How lead-triage turns HubSpot contacts into a score**

Anthropic's small-business plugin, published in the GitHub repository anthropics/knowledge-work-plugins, contains a skill called lead-triage that ranks sales leads held in HubSpot. The skill ships with a reference file, hubspot-scoring.md, which records three things Claude needs for the job: the HubSpot field names to pull, the weights used in scoring, and the defaults for the ideal customer profile (ICP), meaning the kind of company the owner most wants to sell to.

Scoring begins with a filter. Only contacts whose `lifecyclestage` is Lead or MQL (marketing qualified lead) are kept, and any contact whose `hs_lead_status` is Unqualified is dropped. The status field is used again later as a tie-break.

Each remaining lead receives a composite score from 0 to 100. The composite is the sum of four dimensions, each worth between 0 and 25 points.

Engagement is one of those dimensions, and it draws on four fields. Replies come from `hs_sales_email_last_replied`, the open count from `hs_email_open` (used only if within 30 days), site visits from `hs_analytics_last_visit_timestamp`, and outreach volume from `num_contacted_notes`. A further field, `createdate`, supplies the lead's age for the urgency score.

Only activity from the last 30 days counts toward engagement; anything older scores 0. Within that window the points are:

| Signal | Points |
|---|---|
| Email reply in last 14 days | +15 |
| Email open in last 7 days (no reply) | +8 |
| Site visit in last 7 days | +5 |
| >3 outreach attempts, no reply | −5 |